**`amount`, `list_amount`, `currency` and `requests` in a cost row**

These four fields appear on every row of a time bucket's `results` array from `GET /v1/organizations/analytics/cost_report`, the Claude API's legacy Claude Enterprise report. `amount` (post-discount, pre-credit) and `list_amount` (pre-discount list price) are JSON strings in fractional cents, not numbers. `currency` is currently always `"USD"`. `requests` is a number counting API requests, and it is null when `group_by` includes `cost_type` or `token_type`; the ungrouped response gives the count in that case. The endpoint needs the `read:analytics` scope, and new integrations should use `GET /v1/organizations/analytics/cost`.